**Smallest working streaming example for the Claude API, synchronous Python**

*Plain script, no asyncio. Shortest code that streams from Claude Opus 5.6?*

Open `client.messages.stream()` from the Anthropic Python SDK in a `with` block and loop over `stream.text_stream`, the iterator of incremental text:

```python
with client.messages.stream(
    model="claude-opus-5-6",
    max_tokens=64000,
    messages=[{"role": "user", "content": "Write a story"}]
) as stream:
    for text in stream.text_stream:
        print(text, end="", flush=True)
```

Here `client` is your synchronous SDK client. Each `text` is a fragment of the reply, so `end=""` keeps the fragments joined without added newlines, and `flush=True` pushes each one to the terminal immediately. The helper is the recommended way to stream, and it also accumulates the message, which `stream.get_final_message()` returns.